Users of a warehouse-safety app have to type "use the forklift checklist" before the assistant follows the right inspection steps. Many forget, and the developer would like the agent to pick the procedure itself.

Skills in Claude Managed Agents do this. A skill packages domain expertise (workflows, context and best practices) that turns a general-purpose agent into a specialist, and the agent uses it automatically when it is relevant to the task.

A skill can reach the agent in two ways. The developer can attach it through the agent's `skills` array in `agents.create()`. Alternatively, the skill can live in a GitHub repository mounted on the session through the `github_repository` resource. There it sits in `.claude/skills/<skill-name>/`, one directory level deep at the repository root, and is discovered at session start. Either way, an inspector can simply ask about a forklift, without naming the checklist.